**Works locally, fails in a Claude Code cloud session**

A script can succeed on a developer's laptop and still break in the cloud. Claude clones the repository fresh for every Claude Code cloud session, so a file or path that is present locally but absent from a fresh clone won't be found. A command may also have to be invoked differently on Ubuntu than on the local machine. These two mismatches are among the common causes of a failed setup script, the script that runs, if configured, while the session's repository is cloned and prepared.